**Q: Is there any reason to schedule a follow-up sign-out a few minutes after the first one succeeds?**

Yes, a sign-in that was already under way. With the Claude Enterprise Admin API's beta endpoint `POST /v1/organizations/users/{user_id}/sign_out`, such a sign-in can finish during the request or up to 5 minutes after it, and the request doesn't end it.

How you catch this depends on where the person was signing in. If the audit log export, or the Activity Feed in organizations that have the Compliance API, shows a sign-in after your request, send the request again. Sign-ins to apps such as Claude Code aren't recorded in either place, so if the person was signing in to one of those, wait 5 minutes and resend regardless of what the logs show.